**What counts as a tunnel client on a Claude Enterprise MCP tunnel**

*We have three Kubernetes pods running the tunnel stack, and I'd like to add a Docker Compose host as a spare. Does the host count separately?*

It does. Every pod or host that runs the tunnel stack is one tunnel client, and the total is taken across all clusters and hosts on the tunnel. Your plan makes four.

Four at a time is the maximum, but you should run three at most, because a change can add a client. Going above four may not be obvious right away: a client can connect at first and then be refused at a later reconnection. If you want the spare host, reduce the pods to two.